Every month, the finance lead at a game studio emails each project owner to ask how much of their Claude traffic used the pricier quick-output option, then pastes the replies into a spreadsheet. The figures arrive late and rarely agree. That option is fast mode, requested with `speed: "fast"` and billed at premium rates, for example $8 USD per million input tokens and $40 USD per million output tokens on Claude Opus 5.5.

The Usage and Cost Analytics API is the tool for tracking fast mode usage and costs across a whole organization, so it replaces the round of emails. It answers a different question from the `usage.speed` field in a response. That field shows whether one request ran at `"fast"` or `"standard"` speed, while the Usage and Cost Analytics API gives the organization-wide view the finance lead wants.